**Q: I've always understood that Claude subscriptions and the Claude API are entirely separate, with no API credit included. Does that hold for our lab on the Claude Team plan for scientists?**

No. Claude Max, Ultra, and Team plans include monthly credits for the Claude API. On the Claude Team plan for scientists, you receive $20 USD per Standard seat and $100 USD per Premium seat. The credits for all seats are pooled into one monthly balance, and that balance is capped at $500. A group with ten Standard seats and two Premium seats gets $200 plus $200, or $400 a month. A group with six Premium seats would add up to $600 but receives $500 because of the cap.